Two vendor agreements land on a contracts manager's desk at a manufacturing firm, and procurement wants to know whether they match the legal team's standard positions. The team already has a review playbook in GC AI to check contracts against, and the manager does not want to compare each clause by hand.

For this job the GC AI plugin for Claude offers review-document. It reviews one or more documents against a GC AI playbook and summarizes the findings, so both agreements fit within what it accepts. The plugin's listing in the Claude marketplace says to use review-document when the user wants a contract or document checked, redlined, or run through a review playbook. What the manager receives is a summary of the findings from that playbook review.